**Tracing a batch result back to its item**

An app that summarizes support tickets in a Message Batch (many Claude API requests sent together) needs to know which summary belongs to which ticket. Reusing each ticket's existing identifier, such as `tkt-20931`, is the simplest approach, because the result then leads directly back to the ticket. The identifier has to fit some limits: no duplicates inside the batch, between 1 and 64 characters, and nothing other than letters, numbers, hyphens and underscores. It goes in the request's `custom_id` field.